Supported upload types for the Claude API's code execution tool, the server-side tool that runs Claude's code in a sandboxed container, are sorted into three categories:

- **Data:** CSV, Excel (.xlsx or .xls), JSON and XML
- **Images:** JPEG, PNG, GIF and WebP
- **Text:** .txt, .md, .py, .js and similar extensions

The text category is open-ended, with those four extensions given as examples. Source code files such as Python and JavaScript count as text.